**Posting a slow command's output into a Claude Code session**

To report the result of a long test run or similar slow command into a Claude Code session from a script, let the command finish and store its output before connecting. Opening the connection early and waiting on the command risks losing it, since an idle connection is cut off once 30 seconds pass without a complete line. That timeout is enforced by Claude Code on the session's inbox socket, where cross-session messages are delivered.